`option.WithAPIKey` sets the Claude API key on a client in the Anthropic Go SDK. It takes the key as a string and is passed to `anthropic.NewClient`. The option can be left out, in which case the SDK falls back to `os.LookupEnv("ANTHROPIC_API_KEY")` and uses the value of that environment variable.

```go
import (
	"github.com/anthropics/anthropic-sdk-go/v2"
	"github.com/anthropics/anthropic-sdk-go/v2/option"
)

func main() {
	client := anthropic.NewClient(option.WithAPIKey("my-anthropic-api-key"))
	_ = client
}
```